**Q: I assumed memory versions in a Bedrock memory store had the usual create, update and delete calls, but `MemoryVersions.Delete` won't compile in my Go project. Am I missing an import?**

Your imports aren't the cause, because that method doesn't exist. In the Anthropic Go SDK (anthropic-sdk-go), versions of memories are accessed through the beta service `client.Beta.Bedrock.MemoryStores.MemoryVersions`, and it has exactly three methods:

- `Get` retrieves one memory version by its ID.
- `List` returns the memory versions of a store.
- `Redact` redacts a memory version.

There is no `New`, `Update` or `Delete` on `MemoryVersions`. Those three names do exist on the sibling service `client.Beta.Bedrock.MemoryStores.Memories`, where they act on memories and not on versions. The version methods call endpoints at or below `/v1/memory_stores/{memory_store_id}/memory_versions`.